On the wiki of a meal-kit delivery company, a runbook for Claude Console admin sessions says to run `ant auth login --profile admin --admin`. A developer with the admin role now has to register company-wide callbacks and wonders what to change.

Organization webhooks need an `org:admin` token scoped to the default workspace or to no workspace. Two edits to the runbook give a token with no workspace scope: `--scope "org:admin"` replaces `--admin`, and another profile name goes in both commands.

```bash
ant profile list
unset ANTHROPIC_API_KEY
ant auth login --profile webhooks --scope "org:admin"
export ANTHROPIC_AUTH_TOKEN=$(ant auth print-credentials \
  --profile webhooks --access-token)
```

The latest `ant` CLI is required. The `unset` line matters because the SDK and the CLI prefer the key while that variable is set. With only `org:admin`, the `webhooks` profile can't call Claude or run everyday commands, so he switches back afterward to the profile that `ant profile list` marked as active.